**Same secret handling from the terminal and the web client**

Whether a server entry is saved from the MCP Inspector's web client or from a shell, its `env` values and client secrets end up in the same place, the Inspector's secret store, handled the same way. The reason is shared code: the CLI methods that write the catalog of named servers use the implementation behind the web client's server list. Those methods are `servers/add`, `servers/edit` and `servers/remove`, selected with `--method` on `mcp-inspector --cli`.